The same level name means different amounts of thinking on Claude Sonnet 5 and Claude Sonnet 5.5. A team that settled on `high` for the older model cannot assume that `high` will give matching turn length, quality, latency, or cost on the newer one. This is the result of recalibrated effort levels. Since effort is the chief control over thinking on Claude Sonnet 5.5, the right move is to test the levels afresh against the team's own evals instead of carrying the old setting over.